Ngozi, a valuation specialist, has a grid showing how share price moves with discount and growth assumptions, plus a bar chart of price ranges by method. She wants to know what else must support the price target visually.

In the initiating-coverage skill from Anthropic's financial-services repository, her two exhibits are chart_28 (DCF sensitivity heatmap) and chart_32 (football field). The Valuation group in Task 4 names these further required charts: chart_29 DCF Valuation Waterfall, chart_30 Trading Comps Scatter Plot, chart_31 Peer Multiples Comparison, chart_33 Price Target Scenarios and chart_34 Historical Valuation Multiples. Chart 29 needs the DCF calculation details from Task 3, and charts 30 and 31 need the comparable companies data collected in that same task.